An employee of a cruise line used Claude on a hotel lobby computer and can't remember logging out. She still works there, so the administrator's usual script, which removes people from the organization, is the wrong tool.

On November 5, 2026, the Admin API added a way to sign a member out of Claude everywhere. It was a beta for Claude Enterprise (claude.ai) organizations and was used with a beta header.

The action differed from removal. The member stayed in the organization and could sign in again, which suits an employee who needs Claude the next morning. For the same reason it does not replace removing someone who has left.

The request also left some things running. The "Sign a member out everywhere" documentation gives the beta header and lists what the request doesn't end, and the administrator should read it before relying on the sign-out.